**How to give Claude a specialized task with Agent Skills**

Agent Skills are organized folders of instructions, scripts and resources. Claude loads them dynamically when it performs a specialized task. Anthropic launched them on October 16, 2025 as a beta identified by `skills-2025-10-02`.

**Step 1: enable the code execution tool.** Skills depend on it. Having the code execution tool enabled is a requirement for any use of Agent Skills.

**Step 2: see whether a prebuilt Skill covers the job.** The first release shipped Anthropic-managed Skills for four file types:

- PowerPoint (.pptx)
- Excel (.xlsx)
- Word (.docx)
- PDF

A developer who needs Claude to work with a spreadsheet or a slide deck can begin with these and write no Skill at all.

**Step 3: package your own knowledge as a Custom Skill.** When the task depends on domain expertise or on an organization's own workflow, such as a house procedure for assembling a quarterly sales report, build a Custom Skill and upload it through the Skills API. Its endpoints live under this path:

```
/v1/skills
```

**Step 4: consider where the application runs.** Azure customers can use Skills as well. Claude in Microsoft Foundry, available since November 18, 2025 with Azure billing and OAuth authentication, lists Agent Skills among the Messages API features that it supports. The list also includes the Files API, PDF support, tool use, extended thinking, and 5-minute and 1-hour prompt caching.

For request details, the Create Skill API reference describes the upload. Claude's documentation has been hosted at platform.claude.com/docs, next to the Claude Console, since November 19, 2025.